Seven tools appear on the Claude marketplace page for working with Omnisend marketing from Claude. They are `omnisend_create`, `omnisend_update`, `omnisend_delete`, `omnisend_query`, `omnisend_search`, `omnisend_reference` and `omnisend_tool_schema`. All seven belong to Omnisend MCP, the listing that lets users create campaigns and automations, build segments and explore their Omnisend data directly from Claude.